**Q: Our LiteLLM gateway sends requests on to Bedrock behind the scenes, so the Claude Office add-in needs `gateway_api_format` set to `bedrock`, doesn't it?**

Probably not. What matters is the API your gateway exposes to the add-in, and the claude-for-msft-365-install setup guide says that is almost always Anthropic's `/v1/messages`. LiteLLM, Portkey and Kong default to it.

Set `gateway_api_format` only if the gateway is a thin proxy that preserves the upstream wire format: `bedrock` for a pass-through to Bedrock (`/model/{id}/invoke…`), or `vertex` for a pass-through to Vertex (`…:rawPredict`). In that case, point `gateway_url` at the pass-through path, such as `https://litellm.acme.com/bedrock` or a URL ending in `/vertex_ai/v1`.